**Q: Was Claude Opus 3 deprecated the same day the Claude 4 models came out? That's how I remember it.**

The two events were more than five weeks apart. Claude Opus 4 and Claude Sonnet 4 launched together on May 22, 2025, presented as Anthropic's latest models with extended thinking capabilities. The deprecation of Claude Opus 3 was announced later, on June 30, 2025. Keep in mind that June 30 is the date of the deprecation announcement. In order: the Claude 4 pair shipped in May, and Claude Opus 3 was marked as deprecated at the end of June.